**New to Zoom development here. My app only uses the `join_url` that comes from the REST side. Does that count as a Component View integration for the Zoom plugin's preflight checklist?**

It doesn't. The very first check in the Zoom plugin's Web Component View runbook is to confirm that you are on a Meeting SDK embed path for Web Component View, and it rules out an integration that is REST `join_url` only. The runbook calls this step confirming the integration surface. The same step carries a note for anyone on a wrapper platform: Web, React Native and Electron require extra runtime and bridge checks. The Zoom plugin is a Claude plugin for Zoom integrations, kept in Anthropic's `knowledge-work-plugins` repository.